`disableAutoMode` can go in any Claude Code settings file: user (`~/.claude/settings.json`), project (`.claude/settings.json`), local (`.claude/settings.local.json`) or managed settings, which are the settings an organization deploys. It is most useful in managed settings, because users can't override it there. Administrators place it in managed settings to prevent the developers in their organization from using auto mode.

```json
{
  "disableAutoMode": "disable"
}
```